Marisol runs a small bicycle rental stand near the harbor. A visitor who speaks only French wants to ask about routes and return times, and typing sentences into a translator and turning the screen around keeps breaking the conversation.

Live translation in the Claude mobile app is made for this kind of face-to-face exchange. Marisol and the visitor share one phone, and Claude shows each translation on the screen and says it aloud. The feature is in beta on Pro, Max, and Ultra plans, in Claude for iOS (iPhone only) and Claude for Android.

Claude can make mistakes when it translates. Chatting about bike routes is a fitting use, but if the visitor had crashed and needed urgent help, Marisol should not depend on it. Live translation shouldn't be relied on for medical, legal, or emergency situations.